**Letting Claude work in Cowork without step-by-step questions**

Members who don't want Claude to pause and ask about every step of a Cowork task can pick Automatically approve mode, and may change modes during any session. If the mode is missing from their selector, the organization's setting for it is off. On Team and Enterprise plans with separate **Chat** and **Cowork** options, that setting defaults to on, sits in **Organization settings > Capabilities**, and is called **Allow "Automatically approve" mode**. HIPAA-enabled organizations consult Unified Claude Coverage for HIPAA customers.